**What the Steadybit connector gives Claude access to**

The Steadybit connector links Claude to the user's own tenant on Steadybit, a reliability and chaos engineering platform. Through that link Claude can do three things: explore what the user runs, design chaos experiments and execute them against those systems, and interpret the results. All of this work takes place in the tenant that belongs to the user.